**How to point a Claude API telemetry destination at a new collector host**

A telemetry destination tells the Claude API which OTLP endpoint receives its OpenTelemetry spans. These steps move one to a different host.

1. **Confirm the hostname is public.** A name that doesn't exist, or that doesn't resolve to a public IP address, is the likely cause of the delivery error "Invalid address". If you see "Temporary DNS failure" instead, the lookup failed, possibly because the DNS server returned an error.

2. **Enter the final URL.** Don't leave the old address in place and redirect from it. The API doesn't follow redirects: it reports "Redirect (status 3xx)" and disables the destination. Configure the URL that the redirect would lead to.

3. **Clear the API key if you make the change with the SDK or CLI.** On the Claude API, both tools send `ANTHROPIC_API_KEY` in place of your sign-in or token when it is set, and a request to add, change, or delete a destination can then fail.

   ```bash
   unset ANTHROPIC_API_KEY
   ```

4. **Enter the header values again.** A host change in the **OTLP endpoint URL** requires it. A later 401 or 403 most likely means an authentication header is wrong.

5. **Check the paths.** If a **Traces endpoint URL** is set, give it the same new host or clear it. A 404 most likely means that one of the two URLs has a wrong path.

6. **Check coverage.** Spans arrive only for workspaces that an enabled destination covers. If you also added workspaces, allow up to a minute for their spans to appear.